**Q: Does upgrading Claude's web fetch tool from `web_fetch_20250910` to a newer version change anything about data retention eligibility?**

It does. Starting with `web_fetch_20260209`, web fetch versions are not eligible for Legacy ZDR or EFS ZDR by default (ZDR stands for zero data retention). That includes `web_fetch_20260309` and `web_fetch_20260318`. The cause is dynamic filtering, the feature in which Claude writes and runs code to filter fetched content before it reaches the context window. All three newer versions use it, while `web_fetch_20250910` performs a basic fetch. You can switch dynamic filtering off on a newer version by setting `"allowed_callers": ["direct"]` on the tool definition. Web fetch as a whole is ZDR eligible, with restrictions applying to Covered Models.